`--plugin-dir` is a flag you pass when starting Claude Code from your shell. It loads a plugin from a copy on disk for a single session, with no install involved. The flag is meant for plugin authors who are testing their own plugin and want to try the on-disk copy in Claude Code instead of installing it.